A student building her first library-catalog agent wrote a loop that runs only the first lookup Claude asks for in each reply. When she asks about six books, most of them go unchecked.

Her assumption is the problem: with tool calling on the Claude API, Claude can request several tool calls in one assistant message. A message is made of content blocks, and each tool request is its own tool use block. The Claude Cookbook tutorial on Programmatic Tool Calling (November 24, 2025) shows this in its regular tool calling run with claude-sonnet-4-6. One response held seven content blocks. Block 1 was text, and blocks 2 through 7 were six `get_custom_budget` tool use blocks, each with its own ID and input, such as:

```json
{
  "user_id": "ENG003"
}
```

Her loop needs to go through all of the content blocks and run every tool use block it finds.